Fable, Opus, Sonnet and Haiku models, with no Mythos entry, make up one AWS platform's list for keep-tail compaction (beta `compact-2026-09-04`), which shrinks early conversation turns into a summary and leaves the last few intact. The entries are Claude Haiku 5.5; Claude Sonnet 4.6, 5, 5.5 and 5.6; Claude Opus 4.6, 4.7, 4.8, 5, 5.5 and 5.6; and Claude Fable 5, 5.1 and 5.2. Those 14 models are what Claude Platform on AWS offers for it.